**Will tearing down Terraform remove my Slack workspace from Claude Tag?**

No. The workspace stays, and so do the settings stored on it, including any values that Terraform applied. A destroy is therefore not a way to reset Claude's workspace-level behavior in Slack. This describes `anthropic_beta_claude_tag_slack_workspace`, the workspace resource in Anthropic's Terraform provider. It works through the Claude Tag API, which is in beta and is offered only to Claude Enterprise organizations.